An operations engineer at a travel company wants to know whenever someone connects a GitHub account to the company's Claude organization or disconnects one. Her current method is opening the admin page on Fridays and comparing it with last week's screenshot.

Since the company is on a Claude Enterprise plan, the Compliance API has activity types for exactly these two events, which concern links made through the Claude GitHub App:

- `github_app_installation_linked` is the activity type for linking.
- `github_app_installation_unlinked` is the activity type for unlinking.

She looks for those two strings in Compliance API activity in place of the screenshots. The changes matter to several products at once, because Claude Code, Claude Tag, and Claude Security share these GitHub links. The activity types are specified for Enterprise plans, while the Git providers page that lists linked organizations exists on both Team and Enterprise.